**The `/deposition-prep` skill in litigation-legal**

`/deposition-prep` is a skill in the litigation-legal plugin, which Anthropic publishes in its GitHub repository anthropics/claude-for-legal. It takes a witness name as its argument:

```
/deposition-prep [witness name]
```

The skill builds a deposition outline for that witness. To do so it pulls the witness's documents from the eDiscovery platform, organizes topics around the case theory and surfaces impeachment material. Its description says to use it when a user says "depo prep for [witness]", "build a depo outline" or "prepare for [name]'s deposition".